A product researcher has interviewed about thirty users over two months and suspects their complaints shifted along the way. Some context also lives in team chat, email threads and a shared notes workspace, and she wants it all considered together.

Fred, the Fireflies AI assistant that Claude can hand work to through the Fireflies connector, is built for this breadth. According to the Fireflies listing, Fred reads dozens of meetings at a time and compares what was said across them. The listing also says Fred pulls in the apps the user has connected, naming Slack, Gmail and Notion as examples, along with the user's calendar and the web. The researcher can ask Claude to have Fred compare her interviews and draw on her connected Slack and Notion. She must keep the Fred permissions checked when connecting, and Fred sessions can use her AI credits.